Two credentials are confusing a developer at a furniture-moving company. Its crew-dispatch MCP server sits behind a Claude Enterprise MCP tunnel that goes out through a forward proxy. An Owner revoked one token after setup, yet the log still reports a successful sign-in, and the developer wants to know which credential that message is about.

The `relay authenticated` line in the tunnel client's log refers to the connect token: it shows that Anthropic accepted that token. The revoked credential was the setup token, a different one that lets its holder add or revoke a certificate authority on the tunnel. A running install doesn't need the setup token, and it should be revoked as soon as setup passes.

When reading the lines, check their content too. In a passing check, the `relay authenticated` lines list your route names, and the log has no `at capacity` line.